A cost estimate that applies 10% of base input to all cached tokens is right for Claude Mythos 5 but too high for eight other models. Claude Sonnet 5.5, Sonnet 5.6, Opus 5.5 and Opus 5.6 charge 5%, and Claude Mythos 5.1, Mythos 5.2, Fable 5.1 and Fable 5.2 charge 2.5%. The 10% rate holds only outside those two groups. The line item that varies by model in this way is the prompt caching read price.